**Are events seeded through `initial_events` handled differently from ones I post to a Claude Managed Agents session later? I'm wondering about ordering, IDs, and whether they're saved by the time create returns.**

They are handled as if you had posted them to the send events endpoint immediately after creating the session. In Claude Managed Agents (beta), every event in `initial_events` is validated and persisted before the create response comes back. This happens in list order, and the server assigns each event its ID.

Content rules for individual events match that endpoint as well, so seeding brings no looser or stricter per-event format. The same goes for `user.define_outcome`: the conditions for accepting it at creation are those that apply when you send it to a session that already exists.